Picking a Claude model or a thinking level for one run of the computer-use-best-practices agent (Anthropic's claude-quickstarts repository) is done on the command line. The built-in model choices are `claude-haiku-4-5`, `claude-sonnet-4-6`, `claude-opus-4-6` and `claude-opus-4-7`, passed with `--model`. Thinking can be `off`, `low`, `medium`, `high` or `max`, passed with `--thinking`. The README's list of useful flags also names `--max-iters N` and `--skip-preflight`.

```bash
python -m computer_use --model claude-opus-4-7 --thinking high "open TextEdit and type hello world"
```